**The Zscaler Plugin for Claude: Scope and Components**

The Zscaler plugin is listed in the Claude marketplace at claude.com/marketplace/plugins/zscaler. Its listing describes it as a way to manage the Zscaler cloud security platform and names four kinds of work: creating and managing policies, troubleshooting connectivity, auditing security configurations, and investigating incidents across the full Zscaler ecosystem.

Six Zscaler products fall within that scope, each tied to one area. ZPA handles private access and ZIA handles internet access. ZDX concerns digital experience, ZCC is the client connector, EASM covers the attack surface, and Z-Insights provides analytics.

The plugin is made of three kinds of parts. The first is the Zscaler MCP Server, which runs on the user's own computer. The other two are skills, which carry hyphenated names, and slash commands, whose names begin with a forward slash.

Two skills show how differently these parts can draw on the six products. The skill `cross-product-troubleshoot-user-connectivity` spans four of them at once: ZPA, ZIA, ZDX, and ZCC. It investigates a user's connectivity problem end-to-end, looking first at ZCC client status and enrollment and second at ZDX digital experience scores and metrics.

By contrast, `easm-review-attack-surface` is built around a single product. Using Zscaler EASM, it reviews the organization's external attack surface. In the course of that review it lists organizations, retrieves findings, and checks for lookalike domains. The findings include exposed services, vulnerabilities, and misconfigurations.